# Decision guide: which key and which `organization_id` for reading a Connector Request Block

Get Connector Request Block (`GET /v1/organizations/connector_request_blocks/{directory_connector_id}`) returns the object that stops an organization's members from asking for one directory connector. It sits in the Claude API's beta Connectors API, open to Claude Enterprise organizations only, which excludes Claude Platform (Claude Console) organizations and those with HIPAA readiness enabled.

**Which credentials are accepted?**

| Credential | Scope | Condition |
|---|---|---|
| Admin API key | `read:connectors` | None stated beyond the scope |
| Admin API key | `read:org_audit` | None stated beyond the scope |
| Compliance Access Key | `read:compliance_org_data` | Only while the Compliance API is enabled |

**Should the call include `organization_id`?** The answer depends on how the key was created.

- *The key has `read:compliance_org_data` or `read:org_audit` and was created for all of a parent organization's linked organizations.* Pass `organization_id` to read a child of that parent in place of the organization where the key was created. Either the child's UUID or its `org_`-prefixed ID is valid.
- *The key has no organization of its own.* The parameter stops being optional, and it must accompany every call.
- *The key is any other kind.* The only value it may send is the ID of its own organization. Naming a different organization gets a 404.

It follows that an Admin API key with only `read:connectors` suits reading its own organization, while reading child organizations calls for a parent-wide key with one of the other two scopes.